**The `MEMORY.md` limit warning and the resume notice**

`MEMORY.md`, the file used by Claude Code's auto memory, has a load limit of 200 lines or 25KB. Claude Code 2.1.354 added a start-up warning and a line in `/status` that appear when the file is over that limit. The release added a second alert as well: a notice shown when a conversation is resumed in a terminal while it is still open in the desktop app or another terminal, because the two can't see each other's work.